A platform engineer at a travel agency is adding a vendor's booking tool that will sign in under Anthropic's identity. She planned to type the vendor's login address from memory, or to skip that line altogether.

Neither works in Claude Desktop on 3P. The tool is an entry in `managedMcpServers`, the managed list of MCP servers. When `oauth.mode` is `hosted` ("Anthropic-hosted client identity (requires Claude.ai sign-in)" in the in-app configuration window), `oauth.authorizationServer` is required. It is a JSON array of the exact issuer string or strings that the server's authorization server advertises. Anthropic signs the identity only for these issuers, so she copies the advertised string character for character and wraps it in an array even though there is just one:

```json
"oauth": {
  "mode": "hosted",
  "authorizationServer": ["https://auth.example.com"]
}
```

She leaves `clientId` unset, because Claude.ai fills it in.